**`thread_not_found`**

`thread_not_found` is the value of `error.details.error_code` in the 404 error that a continue request receives when the Claude API can't continue a message thread. Message threads (beta header `message-threads-2026-08-12`) keep a conversation on the server, and a continue request adds new messages to it. The error response gives no reason for the failure. Since asking for a model that does not exist also yields a 404, read `error.details.error_code` before you replay the conversation in a new create request.